`usage.cache_creation` on a Claude API response may split prompt cache write tokens by TTL (time to live) into `ephemeral_5m_input_tokens` and `ephemeral_1h_input_tokens`. The split is not always present, so cost code should fall back to the aggregate `usage.cache_creation_input_tokens`. The Claude Cookbook's cost optimization notebook bills that aggregate as 5-minute writes, in Python:

```python
cc = getattr(usage, "cache_creation", None)
w5m = getattr(cc, "ephemeral_5m_input_tokens", 0) or 0
w1h = getattr(cc, "ephemeral_1h_input_tokens", 0) or 0
if not (w5m or w1h):
    w5m = usage.cache_creation_input_tokens or 0
```